For cost allocation, an AWS architect at an insurance company sends each department's Claude Code traffic through its own Bedrock application inference profile. He worries that contracted prices will have to be entered again for every profile.

They don't. With the managed `modelPricing` setting (Claude Code v2.1.242 or later), Claude Code applies the `overrides` row of the model that a profile routes to, once it has resolved the profile to that model. Resolution happens through the `bedrock:GetInferenceProfile` lookup or through the `modelOverrides` map, which pairs Anthropic model IDs with provider IDs:

```json
{
  "modelOverrides": {
    "claude-opus-4-6": "arn:aws:bedrock:us-east-1:123456789012:inference-profile/example"
  }
}
```

A single rate row keyed `claude-opus-4-6` then prices every profile that resolves to Opus 4.6. The architect's job is to make sure each profile can be resolved by one of those two routes.